**Q: If I make my whole project writable in the sandbox runtime, can Claude Code rewrite my git hooks or `.mcp.json`?**

At the project root, no. The sandbox runtime (`@anthropic-ai/sandbox-runtime`, a beta research preview) blocks the highest-risk writes with no configuration on your part, and `denyWrite` wins over `allowWrite`. At the project root it denies `.git/hooks`, `.mcp.json`, `.claude/commands`, `.claude/agents`, and shell startup files. `.git/config` is denied as well, with one opt-out: set `filesystem.allowGitConfig: true` to permit writes to it. On Linux and WSL2 the deny list is built once at launch, so anything the session creates afterward isn't covered.